**Q: Left Claude Code working on my desktop, heading out. Can I steer it from my phone?**

Use Remote Control. It lets you drive your local Claude Code session from claude.ai or from the Claude mobile app, and it is good for steering an in-progress session while you're away from your desk.

What you control is the local session itself. A cloud session, by contrast, runs a task in a fresh cloud sandbox cloned from GitHub, which suits self-contained work you check on later. If what you want is for outside events, such as CI results, to be forwarded into the local session, look at channels, which are a research preview feature.